`input_examples` is an array of example input objects in a Claude API tool definition, sitting beside `name`, `description` and `input_schema`. In this `get_weather` tool, `location` is required and `unit` is optional, so one example includes `unit` and the other omits it:

```json
{
  "name": "get_weather",
  "description": "Get the current weather for a location",
  "input_schema": {
    "type": "object",
    "properties": {"location": {"type": "string"}, "unit": {"type": "string", "enum": ["celsius", "fahrenheit"]}},
    "required": ["location"]
  },
  "input_examples": [{"location": "San Francisco, CA", "unit": "fahrenheit"}, {"location": "New York, NY"}]
}
```